The `employment-legal` plugin in anthropics/claude-for-legal describes its audience in the preamble of its `cold-start-interview` skill. According to that preamble, the plugin is for people who handle hiring, terminations, investigations, leave, policies, worker classification and international expansion. Users for whom this is not their area are pointed to a different command:

```
/legal-builder-hub:related-skills-surfacer
```